**Send the answer that is ready**

One tool is done, another is still working, and the session status says `running`. The finished result can be sent right away, even if its call came second. Delaying it in the hope of seeing more calls can backfire, since the server may be withholding a call until existing ones have answers. These rules belong to async tools in Claude Managed Agents (beta), which let the agent work during open calls. Only one sequence is mandatory: for a custom tool call that requires approval, `user.tool_confirmation` precedes `user.custom_tool_result`.